Amazon Bedrock accounts, Claude Models on Google Cloud (Google managed) projects, and Microsoft Foundry subscriptions can be covered in full by zero data retention (ZDR), which can turn on at any time after a company accepts the Platform Zero Data Retention terms. If customers ("end customers") who aren't eligible already use the covered models there, their traffic moves out before acceptance. A company that has already accepted moves it right away. For a model that Anthropic gave a later date, that model's traffic can move by that date instead.